Managed Agents sessions on Claude Platform can work with Files API uploads through either of two routes. The first is mounting the file in the session's sandbox. The second is referring to the file's `file_id`, the unique identifier returned at upload, inside a `user.message` event. This usage is specific to Managed Agents; the Messages API instead takes the `file_id` in a `document`, `image` or `container_upload` block.